**Sometimes I just want to know whether it's okay to merge right now. Which On-Call Kit routine do I need for that?**

None. According to `templates/routines.md` in Anthropic's On-Call Kit (anthropics/oncall-kit), on-demand answers need no standing routine, which is the kit's term for a scheduled or event-driven instruction pasted into the channel for Claude. When you want the current status, ask in the channel, as anyone there can. The kit's own example is this:

```
@Claude what's the state of things — safe to merge?
```

A question like this works apart from the opt-in weather report routine, so a team doesn't have to install that scheduled report in order to ask for status.